While designing a task board for the Claude Agent SDK email agent demo, Ingrid lists what the board needs on the server side: read saved tasks, run an action, warn the user if it fails, and leave a record for debugging.

The undated UI State and Components Specification proposes `ComponentContext` for such backend operations. Its implementation checklist is unchecked, so the TypeScript interface is a planned design:

```typescript
interface ComponentContext {
  uiState: {
    get<T>(stateId: string): Promise<T | null>;
    set<T>(stateId: string, data: T): Promise<void>;
  };
  triggerAction: (templateId: string, params: Record<string, unknown>) => Promise<ActionResult>;
  notify: (message: string, type?: 'info' | 'success' | 'warning' | 'error') => void;
  log: (message: string, data?: Record<string, unknown>) => void;
}
```

`uiState` reads and writes the persistent data behind components. Ingrid would await `triggerAction` to get an `ActionResult`, the action's outcome, then call `notify` with `'error'` on failure or `'success'` otherwise. The `type` argument is optional, as is the `data` argument of `log`.